For helpful context, a documentation-writing bot opens every request with a header: current branch status, working directory, signed-in user, client version and "turn 7 of 30". The header is recomputed each time and placed in the first user message. Under preserved thinking, which Claude Mythos 5.2 has on the Claude API, that header rewrites text already sent. Each `thinking` block's `signature` covers `system` and every earlier message, so later reasoning is lost (`drop_block`) or the request fails (`error`).

When reading prompt assembly code, look in both `system` and the first user message for per-request values:

- date or time, working directory, git status
- an account or user line
- memory or instruction files re-read from disk
- feature flags
- model or client version strings
- a token or turn counter

An accidental value, such as a timestamp nobody needed, is removed outright.